After sorting leftover failures for a Claude-powered hotel front desk assistant, a developer counts twelve topics, from pet fees to late checkout. None has more than two failing cases, and the assistant's reference file mentions none of them. Should she fix them one per round?

These are the conditions under which eval hill-climbing on Claude Platform swaps its serial loop for a breadth pass: a dozen dimensions, each contributing at most 2 failures, and none with coverage in the artifact being tuned. A breadth pass drafts minimal coverage for every uncovered dimension in parallel and applies it all at once. Under those conditions it covers more ground in one round than the serial loop will in ten. If the content already existed and Claude simply wasn't reaching it, the problem would be structural and would call for reorganizing the file instead.